**Pass the function, not its result**

Writing `fetch_okta_token` instead of `fetch_okta_token()` matters when federating Okta to the Claude API in Python, since the SDK is given the function that requests the Okta token and calls it itself. Four identifiers accompany it: the federation rule, organization, service account and workspace.

```python
client = anthropic.Anthropic(
    credentials=WorkloadIdentityCredentials(
        identity_token_provider=fetch_okta_token,
        federation_rule_id=os.environ["ANTHROPIC_FEDERATION_RULE_ID"],
        organization_id=os.environ["ANTHROPIC_ORGANIZATION_ID"],
        service_account_id=os.environ["ANTHROPIC_SERVICE_ACCOUNT_ID"],
        workspace_id=os.environ.get("ANTHROPIC_WORKSPACE_ID"),
    ),
)

message = client.messages.create(
    model="claude-opus-5-6",
    max_tokens=1024,
    messages=[{"role": "user", "content": "Hello, Claude"}],
)
```

The class that collects these five arguments, imported from `anthropic`, is `WorkloadIdentityCredentials`.